**A 400 after appending a system message: check its position**

Suppose a Claude API request starts returning 400 once the harness adds this entry to `messages` right after an ordinary assistant reply:

```json
{"role": "system", "content": "Primary working directory: /repo/worktrees/x (was /repo)"}
```

On a preserved-thinking model like Claude Fable 5.2, it is tempting to blame the binding check that compares `thinking` blocks with earlier history. The cause here is the preceding message. Only a user message, or an assistant message whose end is a server-tool result, may precede a mid-conversation `role: "system"` message, so this 400 is a placement error.